**Why one colleague gets a choice at sign-in**

Hana, a copywriter at an advertising group, goes straight to her company's Okta page when she signs in to Claude. Her colleague at a sister agency, on another email domain, is asked to pick between two options. She wonders whether one of their accounts is broken.

Both experiences are expected when a Claude parent organization has connected multiple identity providers, which are the single sign-on (SSO) applications that handle sign-in. Users sign in through their email domain's identity provider. Users who can use more than one choose when they sign in.

Hana can use only one identity provider, so she has nothing to pick. Her colleague can use two and selects one at sign-in. Multiple identity providers and split domains are beta features for parent organizations enrolled in centralized management, on Enterprise plans and Claude Platform.